Which results should page someone? A language-learning company that offers Enterprise Frontier Safeguards (EFS) to corporate clients is wiring alerts to the scheduled job that reads each client's user profile. The first version sends an identical alert for anything unusual.

Two warning results for an EFS customer need different responses. When `programs.efs.status` (`Programs.Efs.Status` in C# and Go) is `rejected`, the company moves that client's traffic off EFS. When a feature the company relies on reads `inactive` and the company didn't remove the client's eligibility mark, it asks its Anthropic account team.

The job also has to know which clients get zero data retention (ZDR) instead of EFS. For those clients neither response applies, and the company follows the rules for stopping ZDR in place of both.